A head of legal at an engineering consultancy is tired of explaining the same preferences to every new reviewer: what the firm normally asks for, what it can live with, and what must go up to her or to outside lawyers. She wants these written down once where her contract tooling can find them.

The review-contract skill of the Legal Productivity Plugin, published in Anthropic's anthropics/knowledge-work-plugins repository, looks for the organization's contract review playbook in local settings such as `legal.local.md` or similar configuration files. The playbook should define three things. Standard positions are the preferred terms for each major clause type. Acceptable ranges are terms that can be agreed to without escalation. Escalation triggers are terms that require senior counsel review or outside counsel involvement. Her three categories map directly onto these, and each material clause is then analyzed against the playbook position.